**Q: How do I get my Zoom meeting bot's C++ code to switch on a feature only when it's compiled against a new enough Linux SDK?**

Use a preprocessor check on the SDK version. The partner-built Zoom plugin's Meeting SDK Linux guide, in anthropics/knowledge-work-plugins, shows this pattern for compile-time version detection:

```cpp
// Version detection at compile time
#if ZOOM_SDK_VERSION >= 51500  // v5.15.0
    #define USE_OBF_TOKEN
#endif
```

The number `51500` stands for v5.15.0. When the SDK is at that version or later, the macro `USE_OBF_TOKEN` gets defined. The OBF token is an authentication token, and the guide's join code notes that it can go in `params.app_privilege_token` on v5.15+, if that field exists in your SDK version.